**Q: I'm a junior associate facing my first data room. My understanding is that Claude for Legal has one agent that puts the documents in a table and a separate one that pulls out issues. Right?**

Yes, those are two agents in the `corporate-legal` plugin of Anthropic's Claude for Legal. Tabular Diligence Review runs a tabular review over a data room, with one row per document and every cell cited. Issue Extractor reads documents in the VDR (virtual data room) and extracts issues according to house categories and materiality thresholds. Their commands, in that order, are:

```
/corporate-legal:tabular-review
/corporate-legal:diligence-issue-extraction
```

Both the table and the extracted issues are drafts for attorney review. A lawyer still verifies the work and takes professional responsibility for it.